# Decision guide: protocol error or tool execution error?

A Model Context Protocol (MCP) server has two ways to report a failed tool call under specification version 2026-07-28. The choice depends on what went wrong.

| What happened | Mechanism |
|---|---|
| The tool name is unknown | Protocol error |
| The request fails the CallToolRequest schema | Protocol error |
| A server error occurred | Protocol error |
| An API the tool calls has failed | Tool execution error |
| A date has the wrong format, or a value is out of range | Tool execution error |
| A business logic rule rejected the call | Tool execution error |
| A state handle is expired or unknown | Tool execution error |

**Choose a protocol error** when the problem lies in the structure of the request, which models are less likely to be able to fix. It is sent as a standard JSON-RPC error:

```json
{
  "jsonrpc": "2.0",
  "id": 3,
  "error": {
    "code": -32602,
    "message": "Unknown tool: invalid_tool_name"
  }
}
```

**Choose a tool execution error** when you can give feedback that lets a model correct itself and retry with adjusted parameters. It is sent as a tool result marked `isError: true`:

```json
{
  "resultType": "complete",
  "content": [
    {
      "type": "text",
      "text": "Invalid departure date: must be in the future. Current date is 08/08/2025."
    }
  ],
  "isError": true
}
```

The last table row comes from non-normative design guidance. A state handle is a string, such as a basket ID, that a creation tool returns and later calls pass back. When it has expired or is not recognized, the error should say so, which allows the model to create a new one.

The choice also affects what the model sees. Clients SHOULD pass tool execution errors on to the model. They MAY pass on protocol errors, although recovery from those is less likely.